**Controlling how much judgment moderation allows**

Whether an ad shows a price is an objective fact; how much of it is covered in text is a judgment. A developer using the Claude Cookbook's moderation pipeline ("Content policy enforcement with Claude") controls that balance by listing every knowable fact as a typed field:

```
price_or_rate_shown                  boolean
text_coverage                        enum[low, medium, high]
```

The enum confines the judgment to three values. Claude fills these fields and the rule engine reads them, so the list acts as a contract between the two. It is called the extraction schema, and the developer authors it.